**Three prompting techniques for better design from Claude**

Three prompting techniques improve the design of Claude's outputs. Referencing quality benchmarks names a standard to match, such as "top-tier consulting report" or "premium SaaS product." Framing Claude as a domain expert assigns a perspective, as in "approach this as a senior designer would." The third technique asks Claude to grade its own output against high quality standards and then refine it.